**Q: I messaged the agent "please stop the crawl, keep the indexing going." What happens next, and can I rely on it?**

It's a request, so it isn't guaranteed. In a Claude Managed Agents (beta) session with async tools, a `user.message` is how you end only part of the primary thread's work. The agent can list that thread's open scripts and end one of them, and the server then closes the open calls of that script. The agent might not act on your message, though. If the crawl must end, send a `user.interrupt` event. The cost is scope: an interrupt ends every open script of the threads that it reaches, so indexing on the same thread would end too.